A table entry in the Domain Reference File Template, from the data-context-extractor skill in Anthropic's Data Analyst plugin, documents columns under four headings: Column, Type, Description and Notes. Notes carries gotchas, context or nullability. Relationships and, if applicable, nested/struct fields (fields held inside another column) come next:

```markdown
**Relationships**:
- Joins to `[OTHER_TABLE]` on `[JOIN_KEY]`
- Parent of `[CHILD_TABLE]` via `[FOREIGN_KEY]`

**Nested/Struct Fields** (if applicable):
- `[struct_name].[field_1]`: [DESCRIPTION]
```